To get the same prompt caching behind a gateway as at a provider's own endpoint, Claude Code needs the gateway to leave its caching markers alone. Both the conversation and the appended system context block (file-change notices, for example) then cache normally. The markers in question are `cache_control`, and this dependency holds for LLM gateways, a custom `ANTHROPIC_BASE_URL` and cloud provider base-URL overrides like `ANTHROPIC_BEDROCK_BASE_URL`.